An engineering manager is watching his monthly model bill climb as usage grows, while his users keep asking for better answers. He would like to hear from people who have faced both pressures at once with an enormous user base.

A Code with Claude session titled around caching, harnesses and advisors for building on Claude at GitHub scale addresses that pairing. Its speakers were Mario Rodriguez, GitHub's CPO, and Brad Abrams of Anthropic. Together they broke down how GitHub's Copilot team pushes quality up and costs down at scale. The example carries weight because, as Anthropic's session page describes it, the Copilot team ships Claude to millions of developers and has become one of the most demanding users of the Claude Platform. The manager can watch the recording from the session's page on claude.com.